After a gym chain's assistant began greeting members personally, its developer Femi noticed that each new member's request paid to store the long membership terms again. He had added each member's name and recent bookings to the top of the system prompt in his Claude API requests.

That placement breaks reuse in prompt caching. The prefix is everything from the start of the request through the block marked with `cache_control`, and the API reads the cache only when the prefix is exactly the same as last time. If any text in it changes, the API writes a new prefix instead of reading the old one. Since every member has a different name and different bookings, every member has a different prefix.

Femi's fix is to move the name and bookings after the `cache_control` marker, next to the member's question. The membership terms then form one shared prefix.